An onboarding script for a law firm's research assistant branches on `error.details.error_code` and crashes when that field is absent from an activation failure. The script uses the Claude Admin API to activate External Storage, the firm's bucket for customer-owned storage with Enterprise Frontier Safeguards (beta).

With no code present, the HTTP status carries the meaning. A 400 from activate means Anthropic refused the bucket's details: the AWS account ID, bucket name, or region on Amazon S3, and the region, project number, or bucket name on Google Cloud Storage. The error's `message` explains what to do, so the developer prints it.

A 503 without a code means Anthropic couldn't run its check. Activate can return it on either cloud, and on S3 the attach request can too. The script retries after a few minutes, and repeated failures go to the firm's Anthropic account team.